**What `limits.max_event_read_bytes: 0` means**

For `limits.max_event_read_bytes` (`CMA_LIMITS__MAX_EVENT_READ_BYTES`), the default `0` means that a self-hosted Claude Managed Agents server bases the limit on the container's memory limit. The setting caps the bytes of one thread's events that the server reads into memory, and a turn that reads a larger thread ends the session permanently. A custom value should be at least 1 MiB. The `event read limit` line of the startup log shows which value is in effect.